**Q: I want to add my own team prompt to the support router in the Claude Cookbook. Do the existing prompts share a structure I can copy?**

They do. In the Python routing example of the "Basic workflows" recipe (December 19, 2024), all four team prompts follow one template: a role statement, five numbered guidelines, a line that sets tone or style, and a trailing `Input: ` label. The billing entry of the routes dictionary shows each part:

```python
"billing": """You are a billing support specialist. Follow these guidelines:
    1. Always start with "Billing Support Response:"
    2. First acknowledge the specific billing issue
    3. Explain any charges or discrepancies clearly
    4. List concrete next steps with timeline
    5. End with payment options if relevant

    Keep responses professional but friendly.

    Input: """,
```

The technical, account and product prompts have the same four parts with different content. These are sample prompts, not production code.